If `recommended_model` names a model in a response that is still a refusal, that model was rate limited or overloaded. The field matters for server-side fallback, the beta in which the Claude API retries a refused request on a different model (header `server-side-fallback-2026-07-01`). Two actions address the situation: send the request directly to the model that `recommended_model` names, or raise the rate limits for that model.